`context.tool_use` carries the call ID that a Python timing hook can log, and it may be missing, so the hook falls back to `"-"`. The hook belongs to a driver for the beta browser toolset in the Anthropic Python SDK. It overrides `execute`, notes `time.monotonic()`, delegates to the parent, logs the member `name` with the elapsed time, and returns the result. `MyBrowser` and `log` are your driver and logger. Disable members the driver can't serve in `configs` before use.

```python
import time


class TimedBrowser(MyBrowser):
    def execute(self, context, name, input):
        started = time.monotonic()
        result = super().execute(context, name, input)
        elapsed_ms = (time.monotonic() - started) * 1000
        call_id = context.tool_use.id if context.tool_use else "-"
        log.info("%s %s %.0fms", call_id, name, elapsed_ms)
        return result
```